Billing for interleaved thinking, the reasoning Claude does between tool calls, has two parts. Each round of thinking is first billed as output. It is then billed as input for the rest of the turn. A round that follows an early tool result therefore appears on the input side of the later steps in that turn, which matters when estimating the cost of a task with many tool calls.